Rafael manages a small studio where several engineers use Splice's samples every day. He has read through the tools that Splice offers inside Claude, and he asks whether the set is final or will grow.

Splice's listing on the Claude marketplace says that it will grow. The listing states that more tools will be added over time to the Splice MCP Server, the server that gives music creators discovery and ideation tools based on Splice's royalty-free sample catalog. The stated purpose is to bring more of Splice's capabilities to users' workflows.

This is the listing's own statement about the future, and it gives no dates or names for the additions. The tools that it does name are `describe_a_sound`, `create_stack`, `prompt_to_stack`, `share_stack` and `download_asset`, so Rafael can plan around those five.